**Claude Code 2.1.340 and 2.1.345: when cloud sign-in begins**

Two Claude Code versions mark when it starts signing developers in to a cloud provider, using the **Connection** page fields in the Enterprise Admin Console that Claude Desktop already uses. An admin's setup should be finished before developers reach the relevant one. Version 2.1.345 brings in-app Workforce Identity sign-in and in-app Entra ID sign-in, with an exception for a `broker` sign-in flow where the admin hasn't allowed browser sign-in. Version 2.1.340 brings in-app Google sign-in.